`tool_use_id` is the field that ties a tool's output to the call that asked for it in the Claude Messages API. It belongs to a `tool_result` block and repeats the `id` of the earlier `tool_use` block, the block in which Claude requested the tool. The output goes in the block's `content`, and the block is placed in the content array of a message with the role `user`.

```json
{"role": "user", "content": [
  {"type": "tool_result", "tool_use_id": "toolu_abc123", "content": "72°F and sunny"}
]}
```